The absence of an error doesn't prove that a request's settings were honored by the model that answered it. Consider a Claude Messages API call with a particular effort level that gets refused and passed to a model without that level: the second model proceeds with its own default. A thinking type or fast mode that the second model lacks is treated the same way. This is how server-side fallback, in beta, deals with settings that a fallback model doesn't have.